Jonas saves chat transcripts by joining the streamed text fragments. Some saved replies are cut short, and after a user presses stop, the typing animation never ends.

Both problems come from how previews work in Claude Managed Agents (beta) on Amazon Bedrock. On stream connections that opt in through `event_deltas[]`, `event_delta` events are incremental updates to an event still being produced. They are best-effort and may stop early. The complete content is in the buffered (final) event whose id equals the delta's `event_id`, so Jonas should save that event and let it replace the joined fragments.

A model request can also end early through an error or an interrupt. No buffered event is produced then, and the request's terminal `span.model_request_end` closes the preview. Jonas's interface should stop the animation on either signal: the buffered event or that `span.model_request_end`.